A sales manager reviewing his team's drafts keeps seeing the same stock phrases and wants a short checklist of what to strike. The formats guide of the Common Room plugin's compose-outreach skill lists what to avoid across all of its channels, which are email, call scripts and LinkedIn messages:

- Starting with filler, such as "I hope this email finds you well"
- Starting with defensive language, such as "I know you're busy but..."
- Multi-paragraph messages with multiple asks
- Vague subject lines like "Following up" or "Quick question"
- Fabricated familiarity, such as "I've been following your company for a while..."

In their place, the guide's email format opens on the specific activity the rep noticed about the prospect and closes with a single, low-friction ask.